**`response_inclusion` on `web_search_20260209`: supported?**

*Also, what does it control, and what do I get if I omit it?*

It isn't supported on that version. The `response_inclusion` parameter of Claude's web search tool requires `web_search_20260318` or later, so change the tool's `type` first.

The parameter controls how search result blocks show up in the API response in one specific situation: a code execution call in the same response has completed, and it consumed the search result. That happens with dynamic filtering, where Claude runs web search from code and filters the results before reading them.

Omit the parameter and you get the default, `"full"`, which keeps those blocks in the response. The value `"excluded"` drops them. Results from direct calls, and from code execution calls that paused before completing, always come back in full.